**Q: Getting `Error: Tool 'wait' not found` from the Claude SDK tool runner. I never defined a tool called wait. What is it?**

The wait tool belongs to async tools, the Messages API feature that lets Claude keep working during a slow tool call. The tool runner, the beta SDK helper that runs tools and returns results automatically, doesn't support that feature. When Claude calls the wait tool, the runner treats it like any tool it doesn't recognize and replies with its unknown-tool error, such as the message you saw. You can't work around this from inside your tools either, because a tool function in the runner has no way to return a "still running" result. Async tools need a hand-written tool loop.